When users' primary emails move to a new domain in Google Workspace, two values that Google sends Claude during SSO have to stay constant for each person. Leaving them on Primary email would let them change, so an organization not using directory sync (SCIM) points both at a custom user attribute containing the Claude account address, and keeps them that way. In the Claude SAML app, these are the email attribute's source under Attribute mapping and the Name ID under Service provider details.